**Loop and output changes: members and position**

The "loop and output changes" group of Claude API latency levers has three members: input tokens, the agent loop and output tokens. Each changes what the model sees or writes. By default the group is tested second. Request and display settings come before it, and tradeoffs come after it: fast mode, effort, model choice, thinking off and limits on the longest task. The user's request or the workload's profile can set a different order.